An entity that sues over patents can lose its own patent license on the filing date. The trigger is patent litigation against the Contributor or any other entity, with cross-claims and counterclaims included, alleging direct or contributory infringement by a Contribution or by the Work, meaning the Anthropic, PBC product that was contributed to. What ends is any patent license that the entity received under the agreement for that Contribution or Work. The rule is part of section 3, Grant of Patent License, in the Claude for Legal Individual Contributor License Agreement v2.2.